**Tokens per model per day for the first week of September 2026 (Python)**

A lookup keyed by day and model needs three values from each result: the bucket start, the model, and the token total. Legacy code got them from `/v1/organizations/usage_report/messages` with `group_by[]=model&bucket_width=1d` over the same dates. With the Anthropic Python SDK and Claude's Usage and Cost Analytics API (beta), they are `row.starting_at`, `row.group.model`, and `row.usage.total_tokens`, returned by `client.beta.organization.analytics.usage.list`:

```python
import anthropic

client = anthropic.Anthropic()

rows = client.beta.organization.analytics.usage.list(
    starting_at="2026-09-01T00:00:00Z",
    ending_at="2026-09-08T00:00:00Z",
    time_bucket_width="1d",
    group_by=["model"],
    limit=1000,
)

tokens = {}
for row in rows:
    tokens[(row.starting_at, row.group.model)] = row.usage.total_tokens
```